# How to enable the HIPAA configuration for a Claude organization

Anthropic offers a self-serve flow for turning on the HIPAA configuration in a Claude organization. An eligible admin carries it out, and it is available in Claude Enterprise as well as on the Claude Platform (API).

**Check feature coverage.** Some features fall outside the HIPAA configuration. Anthropic keeps lists in the Help Center and in the API docs, and it tells customers to consult them. Reading these lists first makes sense because the final step below is permanent.

**Find the setting.** The HIPAA configuration appears in Admin settings, under Data and privacy. Links to the Business Associate Agreement (BAA) and to the guide are shown alongside it.

**Complete the flow.** The eligible admin handles three actions in a single flow:

1. Review the Business Associate Agreement and accept it.
2. Download the implementation guide.
3. Enable the HIPAA configuration.

**Warning: the third step cannot be reversed.** After the HIPAA configuration has been enabled for a Claude organization, it can't be turned off. An admin who wants to read the BAA closely, or to compare the organization's features against the Help Center and API docs lists, should do so before enabling it.